**Could one MCP task kick off smaller tasks in the SEP-1686 design?**

Only as an idea for later. SEP-1686, the Model Context Protocol (MCP) tasks proposal created 2025-10-20, described nested task execution under future work, outside the design it defined. In that sketch, a task could spawn subtasks, each with its own task ID associated with the parent. The server would track subtask completion and use the results to advance the parent task. A complex analysis task, for example, might spawn several data-gathering subtasks. The parent would remain pending, potentially in a new `tool_required` status, until every required subtask finished. SEP-1686 is a historical record of the experimental `2025-11-25` feature; consult the current specification for requirements.